**Q: I saw something called Energy Aspects in the Claude marketplace. What does it actually give me?**

Energy Aspects is a plugin listed in the Claude marketplace at claude.com/marketplace/plugins/energy-aspects, and it provides access to the energy market research and data of the firm Energy Aspects. It gives AI agents a direct route to three kinds of material: research reports, real-time commentary from analysts, and timeseries data, meaning numerical values recorded over time. The coverage spans oil, gas, power, and related markets. The listing sums up the plugin in one line, "Access Energy Aspects' energy market research and data", and describes the material as expert energy market intelligence.